A travel-booking startup retires an airline partner's key by deleting its stored credential. The server log shows no failed removal, yet a teammate notices that the cloud secret store still offers to restore the value.

The startup runs self-hosted Claude Managed Agents and keeps vault credential secrets in its own secret manager. Hosted Managed Agents purges secrets when a vault or credential is archived. On a self-hosted server, a secret can remain if the secret manager keeps deleted secrets. AWS Secrets Manager and Azure Key Vault both do: a deleted secret there can be recovered until its recovery period ends.

With either product, the team should treat the airline key as recoverable for the length of that period, even though the archive or delete request went through.